Protecting session files on Kubernetes happens before self-hosted Claude Managed Agents is upgraded, while the previous release is live. From 0.16.0 or earlier, copy out anything needed from sessions that were deleted or lost in a restore, because the upgrade can remove their `/workspace` volumes for good. From 0.17.0 or earlier, stop the old release from deleting files that a session still depends on, which it can do whenever retention is above zero. That fix is `dispatcher.retentionDays` at `0`, applied to the old release, via Argo CD or a comparable tool where one manages the deployment.